**Q: I've written plenty of React but never touched Zoom's video APIs. How would I structure a component that joins a Video SDK session?**

The React example in the Zoom plugin's session join pattern (partner-built, in the anthropics/knowledge-work-plugins repository) defines one component, `VideoSession`, with three string props: `topic`, `signature` and `userName`. It starts from this import and interface:

```typescript
import ZoomVideo, { VideoClient, Stream, VideoQuality } from '@zoom/videosdk';

interface Props {
  topic: string;
  signature: string;
  userName: string;
}
```

The work is divided among four `useEffect` hooks. The first initializes the SDK, the second joins the session, the third sets up event listeners, and the fourth starts the user's own video. State holds the client, the media stream and an `isJoined` flag, while a ref points to the video container.